The **Permissions** tab of an OAuth app in the Claude Console is where the deprecated `org:billing_attribution` scope can be removed, and that removal is permanent. Once the scope is gone from the app, you can't add it back. The scope belongs to Linked billing, the Claude Platform beta in which customers pay for a product's Claude usage through their own Claude organization, and apps created before `billing:attribution` existed can have it.